**Checking my understanding of Claude Code mods: when a mod makes its own tool call, I get no permission prompt, but my deny rules still block it. Right?**

Right on both counts. Since Claude Code 2.1.321, a mod's own tool calls, made through `$.tool.call` or `$.mcp.call`, raise no permission prompt. That holds even under ask rules you wrote yourself, and in `dontAsk` and `-p` runs. Deny rules and organization policy still apply to these calls. If there is a call you don't want a mod to make, an ask rule won't put a prompt in front of it, but a deny rule continues to apply.